A pipeline review should be waiting before the Monday meeting starts, and Claude Cowork can produce it on a recurring basis. A request such as the following has the `/pipeline-review` skill do the scoring and writing at 8:00 AM each Monday:

```
/schedule Every Monday at 8am, run /pipeline-review against the current Salesforce pipeline and write the scored sheet and review doc to a new folder under Pipeline named for the week.
```

This sets up a scheduled task, reachable through the `/schedule` command in the prompt or through Scheduled in the sidebar.